**We chart plugin adoption by RBAC group and key everything on the group name. A few rows came back with a null name. Should we be keying on something else?**

Yes, key on `rbac_group_id`. In the Claude API's Get Plugin Usage response (`/v1/organizations/analytics/plugins`), this field is the tagged group identifier, written `rbac_group_...` with the same spelling as the spend-limits API. It appears only when the request includes `group_by[]=rbac_group_id`.

`rbac_group_name` is the resolved display name, supplied alongside the ID when name resolution is available. It turns null if the group has been deleted or its name could not be resolved, while `rbac_group_id` remains the stable key. Treat the name as a label only.